Devotionals, social media posts, e-books and discipleship materials can all come from the same starting point: one sermon. A pastor who wants a message to appear in these different forms can have it transformed with Claude through a tool built for churches. In Anthropic's customer case study this capability is called multi-format content, and the product that offers it is Pulpit AI.